When Claude declines a medication question in a pet-care advice app, the developer's Python code copies the request, swaps the model and sends it again. The copy still carries `speed="fast"`, the fast mode setting.

For a hand-written retry on the Claude API, delete `speed` to run at standard speed:

```python
retry = {**params, "model": "claude-opus-4-8"}
retry.pop("speed", None)
response = client.beta.messages.create(**retry)
```

Keep `speed` only if you have fast mode on the fallback model, and include any beta that it needs.

The direction of the change also matters if the app uses a credit token, whose validity depends on which fields of the retry match. Deleting `speed` keeps the token valid. Adding `speed` to the retry does not.